A podcast producer's prep tool has Claude look up a guest's past interviews online. For well-known guests the work stops early, and the developer has been restarting the whole request from scratch.

Web search is a server tool, and the Claude Messages API runs server tools in a server-side sampling loop with an iteration limit, 10 by default. On reaching it, the API might return `stop_reason` `pause_turn`. The turn can be continued: add the paused content to the messages unchanged and send again with the same tools and no new user message. In Python:

```python
if response.stop_reason == "pause_turn":
    messages.append({"role": "assistant", "content": response.content})
    response = client.messages.create(
        model="claude-opus-5-6",
        max_tokens=4096,
        messages=messages,
        tools=[{"type": "web_search_20250305", "name": "web_search"}],
    )
```

If the response includes a `container`, pass its ID back too. With Resumable Messages (beta) enabled, continue with the resumption token instead.